Kwame was publishing a collection of Claude Code plugins for his open-source community and wanted an authoritative-sounding name for it. Claude Code would not accept his first choice. He then respelled it slightly and was turned down again.

Such a collection is a plugin marketplace, and Claude Code reserves some marketplace names. It rejects the reserved names, alternate spellings of them, and names that impersonate an official marketplace. The errors include:

```
Cannot add marketplace "<name>": Claude Code reserves this name and cannot register a marketplace under it
"<name>" is another spelling of "<reserved>", a reserved marketplace name
Marketplace name impersonates an official Anthropic/Claude marketplace
```

The second line is why Kwame's respelling failed. His marketplace needs a name that is not reserved, is not a variant spelling of a reserved name, and does not pose as an official Anthropic or Claude marketplace.